# Why mcpdo connections outlast a single command

A connection opened with the MCP Inspector's mcpdo tool is still there when you run the next command, because a long-lived background process is holding it. That process appears on its own: running `mcpdo connect`, or any other command aimed at a connection, spawns it when needed. Since nothing asks you to opt in first, a daemon can be running on your machine even though you issued no start command. In Inspector v2 the process is named `mcpdod`.